Because a Terraform file builds the bucket for Enterprise Frontier Safeguards (beta) customer-owned storage on Google Cloud Storage, you pick a fresh name instead of pointing at an existing bucket. `acme-claude-retention` qualifies. A name like `my-google-data` fails for containing `google`, `goog-archive` fails for its `goog` prefix, and `-acme` fails because both ends need a letter or digit. Stay between 3 and 63 characters, using only lowercase letters, digits, and hyphens. The name you choose goes in the `bucket_name` field of `provider_config` in the Admin API registration request.